On Linux and WSL2, the patterns in `sandbox.excludedCommands` can have no effect at all, even when they are written correctly in `~/.claude/settings.json`. The setting is meant to run matching commands outside Claude Code's Bash sandbox, but Claude Code disregards the whole list under one environment condition. Check whether the variable `CLAUDE_CODE_SUBPROCESS_ENV_SCRUB` has the value `1`, because the list is ignored for as long as it does.